# Decision Guide: Adding Conversations and Files to Zoom Revenue Accelerator

The Zoom Revenue Accelerator API has separate POST endpoints for adding a conversation and for uploading a file. The paths below come from the endpoint inventory in the partner-built Zoom plugin for Claude, and they sit under the base URL `https://api.zoom.us/v2`.

**When the starting point is a file ID or a download URL**, the conversation is added with POST `/zra/conversations`. Its operation ID is `AddConversationByFileIdOrDownloadUrl`.

**When the starting point is a meeting record URL or a meeting UUID**, the endpoint is POST `/zra/users/{userId}/conversations`, with operation ID `addConversationByRecord`. This path includes a user ID, which the first one does not.

**When a file has to be uploaded**, POST `/zra/files` (`UploadZraFile`) handles the upload.

**When the upload is multipart**, two endpoints are involved. POST `/zra/files/multipart/upload_events` initiates and completes the multipart upload, and POST `/zra/files/multipart` uploads the multipart file.

Joined to the base URL, the five choices read as follows:

```text
POST https://api.zoom.us/v2/zra/conversations
POST https://api.zoom.us/v2/zra/users/{userId}/conversations
POST https://api.zoom.us/v2/zra/files
POST https://api.zoom.us/v2/zra/files/multipart
POST https://api.zoom.us/v2/zra/files/multipart/upload_events
```

One check remains after the endpoint is chosen. The plugin's inventory warns that scope names are defined separately for each operation and are frequently granular. A developer should therefore look up the exact scopes on the Zoom API Hub page for the chosen operation before implementing the call. The canonical OpenAPI JSON for these endpoints is published at https://developers.zoom.us/api-hub/iq/methods/endpoints.json.